Lucia is planning a career change and wants Claude's help with résumés and interview practice for a few months. Her hesitation is being tied to a payment long after she has found a job.

The Claude Pro plan, the paid plan for individual consumers, can be cancelled at any time by a subscriber who chooses not to continue. Cancelling is the step she needs to remember, because Pro is set by default to renew automatically at the end of each billing period, monthly or annual. She subscribes through Settings > Billing by clicking "Upgrade plan" and then "Get Pro plan", picks the billing period she prefers, and cancels the plan once she no longer wants it.